Dr. Okafor left clinical practice to analyze healthcare stocks. One of his companies is awaiting a drug ruling, another is closing an acquisition, and a third is changing chief executives. None of these appear on a plain list of earnings dates.

They belong to the corporate events category of the catalyst-calendar skill, which ships in the equity-research plugin of Anthropic's anthropics/financial-services repository. For each company, the skill identifies six kinds of corporate event: product launches or announcements; FDA approvals and regulatory decisions; contract renewals or expirations; M&A (mergers and acquisitions) milestones, namely close dates and regulatory approvals; management transitions; and insider trading windows such as lockup expirations. Dr. Okafor's drug ruling goes under FDA approvals, the acquisition under M&A milestones, and the leadership change under management transitions.